A custom connector is an option for linking Claude to a tool that has no entry of its own in Anthropic's connectors directory. In that situation a user may be able to add the tool to Claude as a custom connector, though this is not guaranteed for every tool. Custom connectors can be found or built, just as Skills can. The same caution that applies to Skills applies here: install connectors only from trusted sources.